# Full content: three uses and one thing to check

Full content is the Claude API OpenTelemetry content mode that adds model prompts and responses to everything that Metadata only, the default, records. It enables three jobs: working out why a run failed or was slow, reading conversations in full, and building evals from real traces. Before enabling it, check where the text will live. Your observability platform stores the prompts and responses under its own access and retention settings, so confirm that those settings meet your organization's requirements. In the Anthropic SDK the value is `content`.